**Response shape and paging for Get Connector Usage**

*Before I write a parser: does the Claude connector analytics call return a bare list, and how will I know when I've fetched everything?*

It returns an object with two top-level fields. For `GET /v1/organizations/analytics/connectors` (beta), `data` is an array of connector activity rows, sorted by connector name, and `next_page` is the cursor for the following page. When no more results remain, `next_page` is null:

```json
{
  "data": [],
  "next_page": null
}
```

A string in `next_page` means there is another page to fetch. The cursor is opaque, so don't parse it or build one yourself. Access is limited to organizations on a Claude Enterprise plan, using an API key with the `read:analytics` scope.